**Q: My Claude agent reads customer records but never touches money. Is Anthropic's payments prompt block any use to me?**

Yes. Anthropic publishes a system prompt block called "Payments, account numbers, and financial records" and recommends it for agents that work with payments, with account numbers, or with figures that other people depend on. An agent with no payment duties still gains from it, since the opening three sentences, which deal with full account, card and government ID numbers, fit any agent that works with customer records. The rest of the block addresses payments, claims that a check was done, figures in reports, and messages written in a person's name. Paste it into your system prompt word for word instead of paraphrasing it.